# Worked example: a Claude Code marketplace on a shared drive

Priya maintains a formatting plugin for a team whose machines all mount the same network volume. A Claude Code plugin marketplace can be hosted on GitHub, on a different git host, at a `marketplace.json` URL, or in a shared filesystem directory. Whichever she picks, the purpose is that teammates can add the catalog, install its plugins and keep getting her changes. She picks the directory.

Her catalog, `marketplace.json`, includes these fields (an excerpt):

```json
{
  "name": "your-marketplace",
  "plugins": [
    { "name": "code-formatter", "source": "./plugins/formatter" }
  ]
}
```

**Adding.** Her teammate Tom has read access to the volume, which is what this kind of host requires. In a Claude Code session he passes the directory path:

```
/plugin marketplace add /Volumes/shared/claude-plugins
```

**Installing.** Tom builds the install command from two `name` fields. The entry's `name` goes before the `@`, and the catalog's top-level `name` goes after it. The directory is called `claude-plugins` and the plugin folder `formatter`, but neither appears in the command:

```
/plugin install code-formatter@your-marketplace
```

**Editing.** The next morning Priya corrects a file under `plugins/formatter` on the volume. She doesn't raise a version number, and Tom runs no update. The entry has a relative-path source and the marketplace came from a shared directory, so Claude Code reads the plugin straight from that directory and makes no copy. Tom already has a session open, so he runs:

```
/reload-plugins
```

He now has the fix. Teammates who skip that command see it the next time they start a session.